Keeping one legal matter's files separate from another's is governed by the setting `Cross-matter context`: unless it is `on`, Claude must not read another matter's files. With matter workspaces enabled, outputs go to `~/.claude/plugins/config/claude-for-legal/employment-legal/matters/<matter-slug>/`, and if no matter is active the user is asked to run `/employment-legal:matter-workspace switch <slug>` or say `practice-level`. In-house users have workspaces off by default and work from practice-level context. These rules come from the `international-expansion` skill in the employment-legal plugin of Anthropic's claude-for-legal repository.